"Free wins" names the five Claude API cost levers that lower what a project pays while leaving output quality where it was:

- prompt caching
- input-token hygiene, which includes a prompt audit
- loop hygiene
- output-token hygiene
- batch processing

All five come ahead of the tradeoff levers, such as effort and model choice, which give up intelligence for savings. The word "free" refers to output quality only: batch processing, for one, adds latency.